A `200` response to a session read is the signal that a new proxy or address is ready for the Kubernetes dispatcher, the part of self-hosted Claude Managed Agents that manages sandboxes. Send that read through the new route, and go no further if any other result comes back. Before the test, the dispatcher and its sandboxes must be down while the servers remain up. You reach that state, when upgrading from 0.16.0 or earlier, by carrying out "Stop running work" up to and including step 3.